**Worked example: a blanket yes on data fixes**

Suppose a skill in the Claude for Manufacturing plugin has been cleaning up plant records with a user. It groups the proposed fixes into classes, each with a rule, a count and example rows. The user then says: "Yes, strip the Rev 2 suffix. And assume the same for everything else."

The plugin's `shared/approval-gates.md` sorts the classes three ways.

*Classes already shown in this conversation.* Where the user has seen the rule, the count and the example rows, "everything else" counts as a yes, because the user has read each one. The skill applies them.

*Classes not yet shown.* These are presented first and asked about. The general rule applies: an approval reaches exactly the item that was displayed, with its details, and an unseen item stays unapproved even when the user says "all" or "same for everything."

*Classes with no automatic fix.* Duplicates, orphans and one-sided records are never applied, whatever yes is given.

The reply then names each class that was applied along with its count, and states that the verbatim values are kept so the change can be undone.

The file calls its reason practical rather than procedural. "Restore the leading zeros" and "pick one of two duplicate work orders" both go by the name "fixes," yet only one of them is safe. A user who agrees to "everything else" while looking at a suffix rule has not weighed a choice between two duplicate work orders, and a yes reaches only what the person could see at the moment of saying it.